Six rights over contributed work pass by license to Anthropic, PBC and to those who receive software it distributes: reproduction, preparation of derivative works, public display, public performance, sublicensing and distribution, applied to the contributions and to such derivative works. The license is irrevocable, perpetual and worldwide, carries no charge or royalty, and is non-exclusive. Contributors to claude-code-playground grant it under Section 2, Grant of Copyright License, of the project's Individual Contributor License Agreement v2.2.